**Progressive disclosure in Agent Skills**

Progressive disclosure is a way of structuring an Agent Skill in Claude Code: essential instructions stay in SKILL.md, and detailed reference material moves to separate files that Claude reads only when needed. SKILL.md links to those files with clear instructions about when to load each one. For example, Claude might read `architecture-guide.md` only when someone asks about system design. As a rule of thumb, keep SKILL.md under 500 lines, and consider splitting content into reference files once it exceeds that.